**Q: I'm starting on the Zoom plugin's Windows local recording guide. I assume its listener class only bothers with the local recording events and skips the cloud ones?**

It doesn't skip them. Step 1 of that Zoom Meeting SDK guide is to implement a recording event listener, a class that inherits from `ZOOMSDK::IMeetingRecordingCtrlEvent` and overrides its virtual callbacks. The example class, `MeetingRecordingCtrlEventListener`, overrides the cloud recording and smart recording callbacks along with the local ones. An abridged declaration:

```cpp
class MeetingRecordingCtrlEventListener 
    : public ZOOMSDK::IMeetingRecordingCtrlEvent {
public:
    virtual void onRecordingStatus(ZOOMSDK::RecordingStatus status) override;
    virtual void onCloudRecordingStatus(ZOOMSDK::RecordingStatus status) override;
    virtual void onSmartRecordingEnableActionCallback(
        ZOOMSDK::ISmartRecordingEnableActionHandler* handler
    ) override;
};
```

Not every override does work. The cloud callbacks in the example print a message, while the two smart recording callbacks and the custom layout callback have bodies that contain only a comment.